**Worked example: extending the Chat SDK × Claude Managed Agents analyst**

A team has the browser research analyst from `managed-agents/chat-sdk` (anthropics/claude-quickstarts) working. They want stricter review of its briefs, an external data feed, and a presence in Discord. Four extensions suggested by the project cover the plan.

Review comes first. The team puts a toolless reviewer agent on the analyst's roster using `multiagent: {type: "coordinator", agents: [...]}`. This red-team pass critiques each draft brief inside a session thread. The handoff shows up as `session.thread_created` and `agent.thread_message_sent/received` events on the stream that the bridge, the code linking the Chat SDK handler to the session, is already reading. The team can therefore route them to the page's activity feed.

Next they adopt outcomes, which grade a brief against a rubric before it is sent. The change is to the event type: `user.define_outcome` replaces `user.message`.

The data feed is an MCP server, and its wiring has three parts. The agent gets `mcp_servers` and `mcp_toolset`, a vault holds the credentials, and the session gets `vault_ids`.

Finally, the Discord adapter goes into `src/bot.ts` beside the web adapter, as a Slack, Teams, Telegram or WhatsApp adapter would. The bridge needs no change, and the JSX "Brief ready" card starts rendering natively. The fenced tool-call trace appears as raw text, so the team has to filter or restyle it for Discord. Since Discord is a webhook surface, its turns are dispatched fire-and-forget and its handler keeps a thread-to-session mapping.